Sending the file itself and sending a reference to it are two separate choices for a prompt or tool call result in the Model Context Protocol (MCP), schema version 2026-07-28. If the block must contain the resource's text or binary data, it uses `type: "resource"` and is an `EmbeddedResource`. If a URI plus descriptive metadata is all that goes in, with no field for contents, it uses `type: "resource_link"` and is a `ResourceLink`.